Tomás compiles supplier data for a furniture importer. He wants his helper agents to hand back answers with links he can check and to admit when they are unsure.

The Claude Cookbook orchestrator-pattern notebook handles this in the system prompt of its search worker, a Managed Agents subagent (beta `managed-agents-2026-04-01`, default model `claude-sonnet-5-5`) that takes tasks from an orchestrator agent. The prompt confines the worker to one focused sub-question. It asks for several query phrasings, cross-checking across sources, evidence as URLs and quotes, and a statement of what remains uncertain. The worker must end by calling `send_to_parent`, a tool that the server gives workers automatically, so Tomás never defines it. In Python, he passes this `system` argument to `client.beta.agents.create`:

```python
system=(
    "You are a search worker researching one focused sub-question for "
    "an orchestrator. Use web_search and web_fetch to find the answer. "
    "Be thorough: try multiple query phrasings, follow promising "
    "links, and cross-check facts across sources. Report back with "
    "the specific answer you found and the evidence (URLs, quotes) "
    "that supports it. If you could not find a definitive answer, say "
    "exactly what you did find and what remains uncertain. Always "
    "finish by calling send_to_parent with your report."
)
```